**Worked example: asking Claude Tag to check your calendar from a Slack channel**

Suppose Priya and her teammates are trying to pick a meeting time in a Slack channel where Claude Tag (beta) is available. Under the beta feature Anthropic announced on September 24, 2026, Claude Tag can use a person's own connectors, meaning links to that person's tools such as a calendar or drive, for that person's request.

Priya asks Claude which afternoons she has free. Answering requires her calendar connector. Since this is the first time a request of hers has needed it, Claude asks her before going further. After that, Claude uses the connector in the thread.

What happens to the answer depends on a choice Priya makes about how results are checked. If she has chosen to review each response, she sees Claude's answer before it posts. If she has chosen auto mode, the answer is posted for her, unless auto mode's sensitive-content check flags something in it. Anything flagged is held so that Priya can review it.

Once the answer is posted, every member of the channel can read it, because anything Claude posts is visible to everyone in the channel. Her teammates can therefore see whatever Claude wrote about her free afternoons, even though the calendar connector itself remains usable only by Priya.